An insurance-claims sorter moves its clients onto paying for their own Claude usage, and two cases won't convert. One client buys Claude through a cloud marketplace, and the nightly reclassification job runs on Message Batches.

Both fall outside Linked billing, the beta feature of Claude Platform OAuth on the Claude API that bills a customer's own Claude organization. Two kinds of request can't be billed to a customer:

- Requests for a customer whose organization can't be billed this way, such as one billed through the AWS, Google Cloud, or Azure marketplace, or one with only a Claude subscription.
- Requests to an endpoint that can't bill a customer, such as Message Batches or Claude Managed Agents.

The product serves these by sending them as requests the developer pays for. That option is closed if Anthropic has limited the developer's organization to billing customers.